**Can I give an uploaded file a limited lifetime with Claude's Go SDK? What are the minimum and maximum?**

Yes. Set `ExpiresInSeconds` on `anthropic.FileUploadParams` when you upload through the Claude Files API. The value is a whole number of seconds, and the clock starts at the upload. The allowed range runs from 3,600 seconds (1 hour) to 7,776,000 seconds (90 days), so a ten-minute lifetime is too short and a six-month one is too long.

With `report` as an open PDF file:

```go
temporary, err := client.Files.Upload(ctx, anthropic.FileUploadParams{
    File:             anthropic.File(report, "report.pdf", "application/pdf"),
    ExpiresInSeconds: anthropic.Int(86400),
})
```

Use `client.Files` with no beta header, which needs Anthropic Go SDK 1.65.0 or later.